**Q: What does a sensible C++ sequence for turning on raw recording look like in the Zoom Windows Meeting SDK?**

The Zoom plugin in Anthropic's knowledge-work-plugins repository uses this pattern once the app is in the meeting. It gets an `IMeetingRecordingController`, confirms that `CanStartRecording(false, 0)` returns `SDKERR_SUCCESS`, calls `StartRawRecording()` and checks its result, then sleeps 500 milliseconds so that recording can initialize before continuing. With logging removed, the code is:

```cpp
IMeetingRecordingController* recordingCtrl =
    meetingService->GetMeetingRecordingController();
if (!recordingCtrl) {
    return;
}

SDKError canStart = recordingCtrl->CanStartRecording(false, 0);
if (canStart != SDKERR_SUCCESS) {
    return;
}

SDKError err = recordingCtrl->StartRawRecording();
if (err != SDKERR_SUCCESS) {
    return;
}

std::this_thread::sleep_for(std::chrono::milliseconds(500));
```